`relaunchEnforcementHours`, the window before a required restart in third-party (3P) deployments of Claude Desktop, moved to a new path in served configuration with v1.46388.1 (2026-09-04). This was a breaking change.

```
old: bootstrap.relaunchEnforcementHours
new: lifecycle.relaunchEnforcementHours
```

That release stopped reading the old path, and earlier versions do not read the new one, so administrators had to move the value under `lifecycle`. The key name in the flat format and in device management did not change.